**Who is allowed to manage cross-organization keys on admin.claude.com? I assumed every parent organization admin could handle all of them.**

Admins can handle some of them. Under Centralized Management, keys that work across all organizations under a Claude parent organization are created and deleted on the API keys page of admin.claude.com, and the required role follows from the scopes on the key:

| Scopes on the key | Role required |
| --- | --- |
| Compliance API scopes | Parent organization owner |
| Group scopes only | Parent organization owner or admin |

An admin is enough when the key carries group scopes and nothing else. Once the key includes Compliance API scopes, bring in a parent organization owner.